**Ballpark for 10 million input tokens and 2 million output tokens: Claude Opus 5.5 or Claude Opus 5?**

Claude Opus 5.5 comes out lower. It launched on September 22, 2026 at $4 / $20 USD per MTok (million tokens, input / output), while Claude Opus 5 was $5 / $25 USD per MTok. At those base rates, your volume works out like this:

| Model | 10 MTok input | 2 MTok output | Total |
|---|---|---|---|
| Claude Opus 5.5 (`claude-opus-5-5`) | $40 | $40 | $80 |
| Claude Opus 5 | $50 | $50 | $100 |

Both rates are 20% lower on the newer model. The comparison assumes that the two models use the same token counts.